`Upload::from_bytes(bytes, "report.pdf")` takes two arguments in the Anthropic Rust SDK: the file's contents come first and a filename comes second. It prepares a Files API upload from data that is already in memory. The media type is added with the same `content_type()` call that a path-based `Upload::from_path` upload uses, and the result goes to `client.files().upload`.

```rust
use anthropic::Upload;

let upload = Upload::from_bytes(bytes, "report.pdf").content_type("application/pdf");
let file = client.files().upload(upload).await?;
```